The tres-report-advisor skill in the TRES Finance plugin for Claude Code groups five reports under balance data. Asset Balances (`RAW_BALANCES`) gives current quantity, fiat value and cost basis. Asset Balances V2 (`RAW_BALANCES_V2`) gives current balances in a cleaner layout for sharing. Asset Balances + Time Capsule (`HISTORICAL_BALANCE`) reconstructs balances at a past date. Asset Balances - Archives (`ARCHIVED_BALANCES`) reads them from a specific past commit snapshot. Balance Trends (`BALANCE_TRENDS`) compares the current balance with the previous one for change detection. The codes in parentheses are the API types used to generate each report.